**Q: Anthropic told us our customers apply to them directly for EFS. We never got an eligibility list or matching script. Are we blocked?**

You aren't blocked. A platform that Anthropic has told its customers apply directly for Enterprise Frontier Safeguards (EFS) needs neither the eligibility list nor the matching script.

Those two items belong to the standard Claude Platform onboarding flow, where you check the customer's eligibility, create and mark their user profile, and wait for Anthropic's approval. In your case, a separate flow for customers who apply to Anthropic takes the place of those three steps. This holds only where Anthropic has told you that your customers apply directly. Other platforms follow the standard steps and do need the list and the script with its instructions.